Subtitles on a live storytelling stage are drawn by a .NET app, and the operator wants a fresh caption panel each time Claude begins a new piece of its reply, with the panel filled as words come and closed when that piece ends.

Those pieces are content blocks, and the Claude API C# SDK has a check for each stage of one. Every item in a `client.Messages.CreateStreaming(parameters)` stream is a `RawMessageStreamEvent`, which offers `TryPickContentBlockStart`, `TryPickContentBlockDelta` and `TryPickContentBlockStop`. The app opens a panel on the first, appends text on the second and closes the panel on the third. Reading the text looks like this:

```csharp
if (streamEvent.TryPickContentBlockDelta(out var delta) &&
    delta.Delta.TryPickText(out var text))
{
    Console.Write(text.Text);
}
```

The shorter names `TryPickStart`, `TryPickDelta` and `TryPickStop` are three different methods on the same type.